**Two routes for handing a secret to a Managed Agents worker**

Code that claims self-hosted Claude Managed Agents (beta) sessions through an SDK can deliver the per-session credential by environment variable or by argument. The variable, set in the sandbox, is `ANTHROPIC_WORK_SECRET`. The argument is named per language:

| SDK | Argument | Method | Poller |
| --- | --- | --- | --- |
| Python | `work_secret` | `handle_item()` | `work.poller()` |
| TypeScript | `workSecret` | `handleItem()` | `new WorkPoller()` |
| Go | `WorkSecret` | `HandleItem()` | `environments.NewWorkPoller()` |

On either route, the value comes from the claimed work item that the poller returns, in its `secret` field, spelled `Secret` in Go.